Priya's team runs Claude through three arrangements: a direct Anthropic account, an AWS setup, and a Google Cloud setup. She wants one script that fetches the messages Anthropic has sent to her organizations, and she worries that it will only work against Anthropic's own host.

The Claude API's List Review Notices endpoint, `GET /v1/compliance/review/notices`, from the beta API reference, lists Anthropic's compliance review notices to the organizations that the API key can reach. It has request examples for three hosts. Each URL ends in the same path, while the base and the authentication differ:

```text
Direct:        https://api.anthropic.com/v1/compliance/review/notices
AWS:           https://aws-external-anthropic.$AWS_REGION.api.aws/v1/compliance/review/notices
Google Cloud:  https://claude.googleapis.com/v1/projects/$ANTHROPIC_GOOGLE_CLOUD_PROJECT/locations/global/claudeOrganization/invoke/v1/compliance/review/notices
```

The AWS form belongs to Claude Platform on AWS, and the Google form to Google Cloud (Anthropic managed). Priya's script picks the base by deployment. A notice comes back only if the key can read every case in its `case_ids`.